**Why did the token count rise after upgrading Haiku?**

A document that measured 10,000 tokens on Claude Haiku 4.5 will measure somewhere around 13,000 on Claude Haiku 5.5, even though not one character has changed. The increase of approximately 30 percent comes from how the text is split into tokens. The cause is the newer tokenizer, the one used by Claude 4.7 and later models, which Claude Haiku 5.5 also uses.